**Looking up who owns a service in Datadog**

Ownership details for a service, namely its owner, team, links and contacts, are held in Datadog's Service Catalog definitions. One API path handles both reading and writing them, and it accepts `schema_version` as a parameter. The datadog-api skill, part of the Datadog plugin in Anthropic's claude-tag-plugins repository, gives the calls as:

```
GET /api/v2/services/definitions
POST /api/v2/services/definitions
```